A research assistant has spent the morning rereading his own settings, because signing in to the lab's sample database from Claude Code ends with "Issuer mismatch in authorization response". He assumes he mistyped something.

The database is an MCP server with an OAuth sign-in, and the fix for this error is on the server side. After the browser step, the authorization server redirected back with an `iss` parameter naming a different issuer from the one in the server's OAuth metadata.

His first step is to try the sign-in again from `/mcp` inside Claude Code. If the error repeats, he should report it to the server operator. The operator needs to make the authorization server return, in the `iss` parameter, the same issuer that it advertises in its metadata. The error's `expected` and `received` values show both addresses.